An internal tools engineer at a furniture retailer has dozens of plugins to review and wants to sort them by how much each can touch. So far she has been opening every package by hand.

The Plugins API for Claude Enterprise organizations offers a first sort in the `reach` field, a single value that summarizes how far a plugin version reaches on members' machines and beyond:

- `remote`: the version declares an MCP server, a CLI, or something that counts as one, whatever else it declares.
- `privileged`: it is not `remote`, but it meets at least one privileged condition (declaring a hook, for example), or the server could not rule one out.
- `contained`: it is neither. Typically the plugin holds only skills, commands, and agents, with no file meeting a privileged condition.

A version with both an MCP server and a hook is `remote`.